**Q: Our Zoom app works. What does the Claude Zoom plugin offer for testing, shipping, and running it?**

The `zoom-general` skill in the partner-built Zoom plugin (anthropics/knowledge-work-plugins) indexes guides for each stage. Before release, "Testing and Development" covers local testing patterns, mocks, and safe development loops, "SDK Size Optimization" reduces bundle/runtime footprint, "HD Video Resolution" enables and troubleshoots high-definition video requirements, and "SDK Wrappers and GUI" evaluates wrapper patterns and GUI frameworks.

To ship, "Marketplace Publishing" takes a Zoom app through Marketplace review, and "Enterprise App Deployment" covers deploying, governing, and operating Zoom integrations at enterprise scale. Once live, "QSS Monitoring" monitors Zoom quality statistics and performance indicators, "Minutes Calculation" computes usage and minute metrics, and "Usage Reporting and Analytics" collects and analyzes usage/reporting data.